**Q: I've been reading refusal fields straight off `stop_details` in the Rust SDK's beta types, since it always describes a refusal. Still safe?**

Not from version 0.5.0 onward. That release of the Anthropic SDK for Rust, dated 2026-12-22, changed `stop_details` in the beta types into a union, which is a value that can be one of several types. A refusal is only one of the possibilities, so your code has to check the type of `stop_details` first and read the refusal's fields only after that. The same version also added `schema_enforcement_failed` to the beta `stop_details` types. The union change came alongside the new support for resumption and server timeouts.